"Make it stop redoing the same work," says the owner of a dog-grooming chain about the appointment assistant, whose prompt code has grown over several rewrites. The developer's first instinct is to sprinkle in settings and see what happens.

The feature to apply is prompt caching on the Claude API, and the work begins with reading code. First, trace the prompt assembly path: locate where `system`, `tools` and `messages` are constructed, and list every input that flows into them. Second, classify each input by stability:

- never changes (the grooming service menu)
- per-session (this customer's pet profile)
- per-turn (the latest message)
- per-request (a timestamp added to each call)

The classification matters because caching is a prefix match, where a change invalidates everything after it. Each label determines where its input belongs in the prompt, and `cache_control` markers come only after that.